**Q: Honest question: what's an "operator service account" in Claude Platform OAuth? I assumed it was the login of whichever engineer operates the app.**

It isn't a person's login. In Claude Platform OAuth, a service account is a non-human account in your Claude organization, the organization account that your company has with Anthropic. Your app's operator service account is the particular service account that your back end authenticates as in order to bill a customer.

The account lives in your organization, even though the customer is the one being billed. Requests that bill a customer go to the Claude API at `https://api.anthropic.com`. These meanings apply only to Claude Platform OAuth, which is prerelease beta software and might not be suitable for production use.